Model Garden hosts the first step of turning on data sharing for Claude Opus 5.6 on Claude Models on Google Cloud (Google managed). Data sharing gives Anthropic access to your prompts to that model and its responses. In Model Garden, consent to the Advanced AI Safety Addendum for your project. Then go to the Claude Opus 5.6 model card, click **Enable**, answer the questions, and accept the terms. With a private offer, the second step differs: accept the offer in Cloud Marketplace and enable the model's location with the `enableModel` API.